# Troubleshooting: unexpected results after using the Storage window in Claude Desktop on 3P

The **Storage** window in Claude Desktop on third-party (3P) lets users free the disk space that their own sessions use. These are common surprises after a cleanup.

**An artifact that was still in use has disappeared.** In Claude Desktop 20.10192.0 or later, the window deletes a chat's artifacts along with the inactive chat even if they're still in use. Automatic deletion of idle sessions doesn't do that.

**An artifact survived although its chat was deleted.** In 20.3155.0 or later, an artifact stays if another chat, a task or a Code session has also changed it. The same happens when the user deletes the chat.

**A project thread wasn't deleted.** Where project chats are on, the window in 20.10192.0 or later first copies the files that Claude made in the thread to the project's folder. It keeps the thread if that copy can't be made.

**A Code session is missing from the list.** The list omits Git worktrees that the app can't safely remove and those of sessions that are running or open.

**Local edits or ignored files are gone.** Removing a worktree also removes files that Git ignores. For a worktree with uncommitted changes, the app asks the user to confirm, and the changes are then lost.

**The Code session still exists after cleanup.** This is expected: the window removes the worktree, while the session and its conversation stay. Before Claude Desktop 6.28899.2, users could also delete inactive Code sessions and their conversations from the window.